Asking a regulatory question in ordinary language and receiving an answer with references is what one Insira connector for Claude is meant to allow. The marketplace listing promises "accurate, referenced answers supported by authoritative regulatory sources". The connector making that promise is the Cortellis Regulatory MCP, which appears on claude.com as Cortellis Regulatory Intelligence.